# Same platform, different spellings: a naming survey of the Anthropic SDKs

Developers who move between languages while building on Claude Managed Agents (beta) meet two kinds of naming drift, one in package names and one in a networking field.

The shortest package name is plain `anthropic`. Python installs it with `pip install anthropic`, Ruby with `bundle add anthropic`, and Rust with `cargo add anthropic`, after which Rust also runs `cargo add tokio --features macros,rt-multi-thread`. C# capitalizes the word: `dotnet add package Anthropic`.

TypeScript and PHP use an `anthropic-ai` prefix. The first runs `npm install @anthropic-ai/sdk`. The second runs `composer require "anthropic-ai/sdk" "guzzlehttp/guzzle:^7"`, which fetches Guzzle 7 at the same time.

Go and Java carry the language in the name. Go's command is `go get github.com/anthropics/anthropic-sdk-go/v2`. Java's artifact is `anthropic-java` in the group `com.anthropic`, at version `3.27.0` in the quickstart. Gradle writes that as `implementation("com.anthropic:anthropic-java:3.27.0")`, and Maven places the three values in the `groupId`, `artifactId` and `version` elements of a `<dependency>`.

The second drift concerns environments, which define the sandbox where an agent runs. An environment with `limited` networking has a list of allowed hosts:

| SDK | Field name |
| --- | --- |
| Java, PHP | `allowedHosts` |
| C#, Go | `AllowedHosts` |
| General form | `allowed_hosts` |

Knowing the right spelling helps when an agent's web search yields no results or its web fetch yields no pages. Those tools run outside the sandbox, yet under `limited` networking the host list applies to them, and an empty list leaves them with nothing to return. A Go developer fixes this by adding the needed hosts to `AllowedHosts`, and a PHP developer does the same in `allowedHosts`.